**Keep pre-compaction messages when an async call is pending**

An unfinished async tool call changes how a `compaction` block is handled on a Claude Messages API message thread (beta header `message-threads-2026-08-12`). Don't discard the earlier messages: the next request contains them, followed by the block, as a full conversation with no `thread` field. Compaction itself remains on. The rule applies to threads using the single permitted form of threshold compaction, and the edit you continue to send is `compact_20260112`.